Two colleagues share a data-cleaning project. Lena works with Claude Code in a terminal, Tom uses the VS Code extension, and both want a quick switch for speedier replies while they tune a script together.

That switch controls fast mode, which makes supported Opus and Fable models up to 2.5x faster at a higher cost per token. Lena runs `/fast`, presses Space to toggle it on or off, and then presses Enter to confirm her choice. Tom uses the **Toggle fast mode** command in the VS Code extension.

One exception would matter if their company ran Claude Code on Google Cloud. There, `/fast` and the `fastMode` setting work differently, and users follow the separate instructions for Agent Platform or for Claude Models on Google Cloud (Anthropic managed) instead.